**Q: Finance is asking whether the new Claude projects come with a new price or get around our spend caps. How is it billed?**

Prices don't change on either Team or Enterprise plans, and your controls still hold: spend limits and admin model settings both apply to the new version of Claude projects, which is in public beta. Billing follows the place where the project was created. A project created from the Chat tab is billed as Cowork use, and one created from the Code tab is billed as Claude Code use. To work out how a given project's use will be billed, find out which tab its creator started it from.